**Which model was this chat using?**

Mei runs AI adoption for a design studio and wants a chart of the Claude models her colleagues pick. So far she has asked people from memory. A developer's first automated report breaks on some very old conversations.

The Claude Compliance API's Get chat messages endpoint (`GET /v1/compliance/apps/chats/{claude_chat_id}/messages`) answers the question per chat. The top-level `model` field holds the model selected for that chat:

```json
{
  "id": "claude_chat_abc123",
  "model": "claude-opus-5"
}
```

The field is a string or null. It may be null for legacy chats that never had a model recorded, which explains the broken report. The developer should group those chats under a heading such as "not recorded" and leave them out of any named model's count. Since `model` sits at the chat level, the chart counts conversations and not individual messages.